A platform engineer maintains the server that hands configuration to her team's desktop apps. She has been asked to allow only documents, images, and small text files to come down from remote development hosts, and she needs to know where the setting goes in the JSON.

Claude Desktop 5.1231.0 or later reads `remoteFileDownloads` for downloads from SSH hosts and WSL Code sessions. In a bootstrap response, the configuration that a bootstrap server returns, the key goes inside the `codeSurface` object:

```json
{
  "codeSurface": {
    "remoteFileDownloads": "limited"
  }
}
```

`limited` allows `.pdf`, `.docx`, `.xlsx`, and `.pptx` files up to 25 MiB, images up to 10 MiB, and text files up to 1 MiB. The new value applies without a relaunch, unless a device's profile of only app-behavior keys holds the key and takes precedence.